`RetentionKey` is the KMS key that encrypts a customer-held S3 bucket in Anthropic's Enterprise Frontier Safeguards (EFS) CloudFormation template. The read role may call only `kms:Decrypt` on it. The ingest and maintenance roles may call `kms:GenerateDataKey` as well as `kms:Decrypt`. Each grant names this key and applies only to calls made through S3, as the read role's statement shows:

```yaml
- Sid: DecryptThroughS3
  Effect: Allow
  Action: ["kms:Decrypt"]
  Resource: {"Fn::GetAtt": [RetentionKey, Arn]}
  Condition:
    StringEquals:
      kms:ViaService: {"Fn::Sub": "s3.${AWS::Region}.${AWS::URLSuffix}"}
```